**Enable import** is a switch in the Enterprise Admin Console, found under **Claude.ai data import** on the **Capabilities** page of **Organization settings > Desktop 3P**. It is off by default. When an admin turns it on, Claude Desktop users can use the import wizard to import their claude.ai conversations and any local sessions that the migration to the console left out.